A developer running a nightly summarizing job wants one handler for anything that goes wrong inside the Anthropic Ruby SDK. Everything the SDK raises on its own behalf derives from `Anthropic::Errors::Error`, defined in `lib/anthropic/errors.rb`, so one clause rescues the family:

```ruby
anthropic = Anthropic::Client.new

begin
  anthropic.messages.create(
    max_tokens: 1024,
    messages: [{role: "user", content: "Hello, Claude"}],
    model: Anthropic::Model::CLAUDE_OPUS_5_6
  )
rescue Anthropic::Errors::Error => e
  warn(e.message)
end
```

Some exceptions are deliberately outside that family and pass this clause by. Bad arguments or option combinations at public entry points raise `ArgumentError`. A resource that a platform client can't offer raises `NotImplementedError`. If her job should handle either, it needs a separate rescue for it.